**Minimum Claude Desktop version for moving to a third-party provider?**

Install the latest Claude Desktop release on each device when you move from Claude Enterprise to Claude Desktop on 3P (Claude Desktop on a third-party provider). Two specific thresholds also apply.

A device that is moving from an earlier third-party configuration to the Enterprise Admin Console should be on 5.11492.0 or later before its user signs in, because earlier releases migrate fewer items. Session export needs 4.23118.0 or later on both devices.

Version requirements and settings change between releases, so confirm the current requirement before you change a setting.